`AnthropicVertexClient` and `AnthropicFoundryClient` are the Anthropic C# SDK's clients for using Claude on Vertex and on Foundry. The first is declared in `Anthropic.Vertex`, the second in `Anthropic.Foundry`. Neither belongs to the `Anthropic` namespace that holds `AnthropicClient`, and each is installed as a separate NuGet package.

```csharp
using Anthropic.Vertex;  // AnthropicVertexClient
using Anthropic.Foundry; // AnthropicFoundryClient
```